"If someone hides instructions in an error message and the agent follows them, can it hand over our login?" Dana, who reviews tooling for her team, asks this before approving a scheduled triage job.

In Claude Managed Agents, an `mcp_oauth` vault credential is keyed by `mcp_server_url`, the address of the MCP server it unlocks. When a session's agent declares an `mcp_servers` entry with exactly that URL, Anthropic attaches the token to the connection outside the sandbox. The container never holds the token, which leaves a prompt injection nothing to read.

The arrangement depends on an exact match. The agent's `mcp_servers[].url` and the credential's `auth.mcp_server_url` must agree character for character. In the Sentry triage quickstart from Anthropic's claude-quickstarts repository, both are:

```
https://mcp.sentry.dev/mcp
```

Dana checks those two fields side by side.